A developer in Osaka builds small apps alone and has just started a company with one friend. She wanted an in-person day about building with Claude that was meant for people in her position.

Anthropic's Code with Claude: Extended Tokyo fit that description. It was scheduled for 11 June 2026 in Tokyo as a second event just for independent developers and early-stage founders, added to meet demand. It offered three kinds of content: founder stories, builder deep-dives, and laptops-open workshops from Anthropic's Applied AI team. The published day began with check-in and breakfast from 08:30 to 09:30, followed by a community general session with Boris Cherny, Head of Claude Code at Anthropic, from 09:30 to 09:45. A closing reception was listed from 15:45 to 18:00.